If `query()` or `startup()` with `continue: true` throws when a Claude Agent SDK `SessionStore` is attached, check whether the store can enumerate its sessions. That option depends on an optional method that takes a project key and returns `{ sessionId, mtime }` entries. The helper `listSessions({ sessionStore })` relies on the same method and also throws without it, except when `listSessionSummaries` is implemented. The method in question is the store's `listSessions`, named `list_sessions` in the Python SDK:

```python
async def list_sessions(
    self, project_key: str
) -> list[SessionStoreListEntry]: ...
```